If Claude Enterprise rejects a code entered for spend tracking, it may depend on invisible characters, as combined emoji and some Persian or Sinhala words do. Spaces and commas are accepted, and the length limit is 256 characters. Whatever is entered should be free of sensitive information, because every user in the organization can see it. These rules govern the values of project, chat, and session tags, and the visibility warning covers tag names too.